An interface VPC endpoint is what AWS PrivateLink uses to connect a VPC to Claude Platform on AWS. Create it in the AWS region of your workspace, and give it the endpoint service name in this format:

```text
com.amazonaws.{region}.aws-external-anthropic
```

In `us-east-2` that becomes `com.amazonaws.us-east-2.aws-external-anthropic`. The base URL hostname, `aws-external-anthropic.{region}.api.aws`, is a different string from this service name.